Anthropic's published key fingerprints table decides which signing keys are legitimate for the Access Transparency log, which is in beta. If a key is missing from the table, it is not legitimate, regardless of what the Compliance API endpoint `GET /v1/compliance/transparency_log/keys` returns. The table is kept in Anthropic's documentation, outside the API. Retirement does not remove a row: a retired key remains listed along with its service dates.